Devon does the office work for his family's plumbing business. One supplier's name is printed in capitals on some bills, in mixed case on others, and with a number after it on the rest. He does not want three records for one company.

The ap-processor skill in Anthropic's Small Business plugin matches the printed vendor name to the vendor's ledger record before it codes a bill. It tells Claude to handle the common noise in printed names, such as capitalization, a suffix like "CO", or an appended number. In the skill's example, these are usually one vendor:

```
ACME SUPPLY CO
Acme Supply
ACME SUPPLY #4412
```

The word "usually" is the skill's own, so the pattern is typical rather than certain. Each extracted bill keeps the vendor name as printed along with the matched ledger record.